A DRI, in Anthropic's May 14, 2026 article "How Claude Code works in large codebases," is one person who owns an organization's Claude Code configuration. Anthropic presents the DRI as the minimum viable version of ownership for organizations without a dedicated team. This person has the authority to make calls on settings, permissions policy, the plugin marketplace, and conventions for CLAUDE.md, the context file Claude reads automatically. The DRI is also responsible for keeping all of these current.